**Is there a length limit on group names when creating Claude Enterprise groups through the Admin API? Ours come from long department titles.**

Yes, `name` must be 1 to 255 characters long. You send it to `POST /v1/organizations/rbac_groups` with an Enterprise Admin API key that has the `write:rbac_groups` scope. Using the Python SDK:

```python
client = anthropic.Anthropic()

group = client.beta.organization.rbac_groups.create(name="Customer Support Operations")
print(group.id, group.name)
```

The new group starts out empty: it has no roles attached and nobody in it. Members are added afterwards through a separate endpoint, so keep the returned `id`. Group endpoints exist only for Claude Enterprise organizations and are unavailable to Claude Console organizations.